Yesterday Sofia, a QA engineer, wrote instructions telling Claude Code how to structure bug reports. Today she asks for a bug report and gets one that ignores her template. She cannot tell whether her instructions failed to load, loaded but were not triggered by her request, or lost out to a teammate's similar set.

Her instructions are a Claude Code skill, guidance in a SKILL.md file that Claude Code reads automatically when a request matches. Triggering, loading, priority-conflict, and runtime issues with skills can be diagnosed with two aids: the skills validator and this command:

```
claude --debug
```

Sofia's three suspicions correspond to loading, triggering, and priority-conflict issues, so both aids apply to her case. The Claude Academy course "Introduction to agent skills" teaches how to diagnose all four kinds of issue with them.